`prefix_mismatch_behavior: "error"` (beta header `thinking-binding-controls-2026-08-01`) gives a Claude API compaction test two readable outcomes on a model that runs the prefix check, such as Claude Fable 5.1. The prefix check compares sent-back thinking with the conversation that produced it. Passing looks like a 200 response whose `input_transformations` array has no entries: nothing failed and nothing was dropped. Failing looks like a 400 error stating that the block is bound to a different conversation. The error message opens with the path of the first failing block.